Marcus administers a fleet of enrolled Mac and Windows laptops. He wants his company's Claude Code rules to live on each machine in a form that developers can't edit away.

Endpoint-managed settings for Claude Code, one of two ways to deliver managed settings on Claude Enterprise, fit this case. IT deploys them directly to devices, either through native OS policies (macOS managed preferences or the Windows registry, via Jamf, Intune, Group Policy and similar tools) or as a `managed-settings.json` file pushed to the system path. The file should be protected with OS-level permissions so end users cannot modify it.

On enrolled devices this gives stronger guarantees than server-managed settings, the channel defined in the admin console, because the OS prevents user tampering. Marcus should coordinate with the organization's Owners: if server-managed settings deliver any keys, endpoint-managed settings are ignored entirely.